**Q: In dollars, what do I save by waiting for compaction before raising effort and registering another tool?**

About $0.20 USD per session in Anthropic's August 24, 2026 triage-agent test on Claude Sonnet 5 with the 5-minute prompt cache, with a 95% confidence interval of $0.11 to $0.29 USD.

Sessions started at low effort, then switched to the default effort and added one tool. Done mid-session, the effort change rewrote 39,000 cached tokens and the added tool rewrote 60,000, which cost $0.23 USD per session in cache re-writes and $0.95 USD overall. Doing both together on the first request after the first compaction (when the context has just been summarized) averaged $0.75 USD. Each arm had five sessions.